An operations analyst wrote a script that clicks a "Submit" button at a fixed spot on the screen. It worked on her desktop monitor and missed the button once the window was resized.

The Browser Automation Demo (`browser-use-demo`) in Anthropic's claude-quickstarts repository handles this problem with element references. Its JavaScript utilities generate a `ref` identifier for page elements, and an action can target that `ref`. According to the demo's README, these identifiers give reliable targeting across screen sizes and replace brittle pixel coordinates, which break when windows resize.

In practice, the `read_page` action returns the page's DOM tree, meaning its structure of elements, with refs attached. A mouse action such as `left_click` then accepts the `ref` as an alternative to a `coordinate`. The utilities are kept in the folder `browser_use_demo/browser_tool_utils/`.